**I want an audit of my repos, not fixes. And earlier a quick question turned into a whole thread. How do I control this in a Claude Code project?**

Say so in the project conversation. For the audit, write "Tell me what's wrong in these repositories and don't fix anything yet". That lets you go through the findings before any of them becomes a thread, the session Claude starts to carry out a piece of work.

For the second case, a quick question usually gets its answer in the conversation, but Claude decides where each message goes. When it starts a thread for something you meant as a quick question, reply "Answer that here instead of starting a thread". Projects are in public beta on Pro, Max, Ultra, Team, and Enterprise plans.